"Only use our two partner sites" sits in the system prompt of a knitting-pattern finder, and the developer also strips unwanted links afterward with a regular expression. She would rather set the boundary in configuration.

Claude API server tools that access the web accept two fields on the tool object for this purpose: `allowed_domains` lists where Claude may go, and `blocked_domains` lists where it may not. A request can use one or the other, never both together. Entries are written without the HTTP/HTTPS scheme, so `example.com` is right and `https://example.com` is not. In Python:

```python
client = anthropic.Anthropic()

response = client.messages.create(
    model="claude-opus-5-6",
    max_tokens=4096,
    messages=[{"role": "user", "content": "Find a beginner scarf pattern"}],
    tools=[
        {
            "type": "web_search_20250305",
            "name": "web_search",
            "allowed_domains": ["example.com", "example.org"],
        }
    ],
)
```

Because she has a short list of approved sites, `allowed_domains` is the field to choose.